**Q: I'm new to these teacher skills. When the check-for-understanding one finishes, is Claude meant to tell me which files it made and what it fixed along the way?**

It is told not to. The closing step of Anthropic's `k12-check-for-understanding` skill has a plain-language rule: Claude should never mention formats, file names, templates, how the documents were made, or the verification and what it changed. Verification is the skill's earlier step in which the written items are tested and corrected. The skill gives a pair of examples for the handoff message. The approved wording is "Here's the check and a guide for reading the responses," and the wording to avoid is "I've written two HTML files."